Claude Managed Agents cloud sandboxes (beta; the containers that run sessions from `type: cloud` environments) show the same status for both data-handling programs, with different details:

| Program | Status | Detail |
| --- | --- | --- |
| Zero data retention (ZDR) | Not eligible | Exception for self-hosted Managed Agents under Legacy ZDR |
| HIPAA | Not eligible | Applies to all Managed Agents sub-features |

Only the ZDR row has an exception, and it concerns self-hosted deployments.